Before adding approval pauses to a Claude Managed Agents (beta) agent, look at the `anthropic-java` version in the project's dependencies. It has to be 2.63.0 or higher. A declaration like this one meets the requirement:

```xml
<dependency>
    <groupId>com.anthropic</groupId>
    <artifactId>anthropic-java</artifactId>
    <version>3.24.0</version>
</dependency>
```

The feature that needs this minimum is the `auto` permission policy, written in Java as `BetaManagedAgentsAutoPolicy`. Once it is set, a tool call may stop for approval; reply `deny` if nobody is watching, and never approve every pause with `allow`.